**Can Claude open an attachment on one of my Gmail messages, or only read the email body?**

It can open and save attachments, each up to 12 MB, when two conditions hold. Your organization runs Claude Desktop on third-party inference with a `managedMcpServers` entry for Google's Gmail MCP server (the admin-defined list of MCP servers), and the app is version 19.56994.0 or later. The admin also has to enable the Gmail API in the Google Cloud project, let devices reach `gmail.googleapis.com` and `gmailmcp.googleapis.com` over outbound HTTPS, and make sure the server's `toolPolicy` doesn't block the download, since the rule for `get_message` covers it too. If it isn't working, check your Claude Desktop version first.